Tool support in `@anthropic-ai/bedrock-sdk`, Anthropic's TypeScript SDK for Amazon Bedrock, grew over three releases. Version 0.10.0 (2024-05-30) added support for tools. Version 0.25.0 (2025-09-17) added the `toolRunner` helpers to the client. Version 0.31.0 (2026-06-18) changed streaming so that partial tool JSON input was parsed lazily.